**How to search Confluence and Slack for brand material with Brand Voice**

Tribe AI's Brand Voice plugin for Claude Cowork finds brand materials through its discover-brand skill, started with this slash command:

```
/brand-voice:discover-brand
```

The skill's search strategies say that enterprises often store official brand documentation in Atlassian Confluence spaces, while Slack holds informal brand discussions, decisions and evolving brand voice patterns. These steps follow its guidance for both.

**Confluence**

1. Search spaces named "Marketing", "Brand", "Communications" or "Sales Enablement", and spaces labeled "brand", "style-guide" or "guidelines".
2. Run page-level queries such as "voice and tone guidelines", "content standards" and "editorial guidelines".
3. Look for templates with "email template", "proposal template" and "presentation template".
4. Find the brand root page in the hierarchical page tree, then explore its children.
5. Check recently updated pages, because brand guidelines evolve.
6. Treat a page with many watchers as important shared content.
7. Search attachments, since PDF brand guides may have been uploaded to pages.

**Slack**

1. Look for channels such as #brand, #marketing, #brand-voice, #style-guide and #creative.
2. Read channel topics and descriptions for brand-related content.
3. Search messages for terms such as "brand voice" and "brand update".
4. Open the pinned messages in #brand and #marketing, because pinned items often contain approved brand resources or decisions.